The nightly batch job of a spreadsheet assistant started getting 400 errors from Claude on Amazon Bedrock. Its requests name no linked project. The day before, an administrator had enabled a data-storage setting across the AWS Organization, hoping to cover every business customer at once.

That setting was Enterprise Frontier Safeguards (EFS), and it is a likely suspect: on a platform that serves Claude to end customers through Bedrock, EFS turned on for the whole account or AWS Organization can make requests that don't name a linked project fail with a 400 error. It also defeats isolation, because EFS belongs only on the projects of eligible end customers, and the platform attests to each customer's eligibility separately. The account-level opt-out is `aws bedrock put-trusted-access-program-account-enrollment --program-identifier anthropic-efs --opt-in disabled --region us-east-1`, repeated for `anthropic-edc` (Enterprise Data Controls); it could end the account's zero data retention.